**The same destination keeps getting blocked**

When Claude Code auto mode denies calls to one destination again and again, the usual cause is that its classifier lacks context about that destination. By default it trusts only the working directory and the current repo's configured remotes. Supply the context by listing the destination in `autoMode.environment`, or let Claude Code draft the entries by running `/auto-mode-setup`.